**Fable 5.1 and Mythos 5.1 drop Sonnet 5.5 and Haiku 5.5 reasoning**

Even a move to a more capable model can lose reasoning. Claude Fable 5.1 and Claude Mythos 5.1 read thinking blocks from neither Claude Sonnet 5.5 nor Claude Haiku 5.5. Both kinds of block carry over to Claude Fable 5.2, Mythos 5.2, Opus 5.6, Opus 5.5, Sonnet 5.6, and Sonnet 5.5. Haiku 5.5 reads its own blocks but not those of Sonnet 5.5. Preserved thinking governs each of these pairs.